# Recipe: three differently traced clients in one C# tutoring app

A tutoring application built on the Anthropic C# SDK has three kinds of Claude API traffic: student chats, a nightly batch of practice questions, and miscellaneous calls. The team wants different OpenTelemetry behavior for each. A span is the trace record of one operation.

**Start with the tracer provider.** This object collects spans, and it must be registered before the first call that should be traced, so the team builds it at startup.

```csharp
using var tracerProvider = Sdk.CreateTracerProviderBuilder()
    .AddSource("com.anthropic.sdk.csharp*")
    .AddConsoleExporter()
    .Build();
```

**Miscellaneous calls** use a client with no tracing settings. With the provider in place, its spans arrive without further setup.

```csharp
AnthropicClient generalClient = new();
```

**Student chats** use a client that records content in its traces, which is done by setting the content mode.

```csharp
AnthropicClient client = new()
{
    OpenTelemetry = new() { Traces = new() { ContentMode = OpenTelemetryContentMode.Content } },
};
```

For each chat, the app derives a client with `WithOptions` and assigns a conversation ID. Every turn of that chat is sent through `conversation`, so that its traced calls carry `conv_42`.

```csharp
var conversation = client.WithOptions(options => options with
{
    OpenTelemetryRequest = new() { ConversationId = "conv_42" },
});
var message = await conversation.Messages.Create(parameters);
```

**The nightly batch** would crowd the console with spans that nobody reads, so it gets a client with spans disabled. `OpenTelemetry = false` applies to this client alone, and the other two continue to emit spans.

```csharp
AnthropicClient quietClient = new() { OpenTelemetry = false };
```